**MCP tool results that contain images (Claude Code 2.1.283)**

MCP tool results are what a connected MCP (Model Context Protocol) server hands back to Claude Code after one of its tools is called. Claude Code 2.1.283, released September 25, 2026, improved how images in those results were handled: each image returned by an MCP tool was also saved to a file. With the image on disk, Bash, Read and other tools could open it.